**An echo that already has a timestamp**

Seeing a filled-in `processed_at` on the echo of an event you sent moments ago is expected for some event types in Claude Managed Agents. The field marks when processing finished, and these events are processed on receipt, so no queued period with a `null` value occurs. The types with this behavior are `user.define_outcome`, which starts a rubric-graded iterate loop, `user.custom_tool_result`, which answers a custom tool call, and `user.tool_result`.